**Q: I've been editing my own settings.json for an hour trying to clear Claude Code's "Managed settings document could not be parsed" error. What am I missing?**

You're editing the wrong file. Nothing in your own settings files causes or clears this error, because it concerns a managed settings document that your organization deployed. If you don't administer the machine, ask your administrator to fix it.

An administrator can correct the named document so that it parses as a JSON object, or remove the file, profile, or registry value that the error names. An empty `managed-settings.json` is fine: Claude Code counts it as `{}`, and it doesn't block launch.